Months ago, someone at a construction company registered the desktop app with the identity provider using a return address that begins with `http://localhost`. The new administrator, Kwame, cannot get the registration changed and needs Claude Desktop to match it.

The sign-in is for the company's bootstrap server, an HTTPS endpoint that returns each user's Claude Desktop configuration, and the provider is described in the `bootstrapOidc` object. Its `redirectHost` field takes one of two values, `127.0.0.1` or `localhost`. The value `localhost` should be used only if the provider's registered redirect URI specifies it, as Kwame's does.

```json
{"clientId":"YOUR_CLIENT_ID","issuer":"https://idp.example.com","scopes":"YOUR_SCOPES","redirectHost":"localhost"}
```

If the provider also requires an exact port match, he sets `redirectPort`, and the registered URI is `http://localhost:<port>/callback`. An MDM profile takes the object as one JSON string.